Whether PHP code has to run Claude's tool loop manually depends on which client it holds. On Amazon Bedrock's `MantleClient` and Microsoft Foundry's `Foundry\Client`, the answer through at least version 1.22.0 of the Anthropic PHP SDK is yes, because neither exposes `->beta`. The helper those clients miss is the SDK's tool runner, which is still in beta and is reached through that property:

```php
$client->beta->messages->toolRunner()
```